# Who does what in a Claude Managed Agents workflow run

Four parties share the work when dynamic workflows, part of the Claude Managed Agents beta, is in use. Dynamic workflows is the feature that lets an agent write workflows and start runs. A workflow is a program that runs many agents and combines their returns, and a workflow run is one workflow's execution.

| Party | Responsibility |
|---|---|
| You | Describe the work, guide how it is done, list any predefined agents, and follow runs on the session's event stream |
| The agent that the session runs | Writes the workflow, starts the run, and stops it when you ask |
| The workflow program | Receives each agent's result, determines which agents run next, and writes their prompts |
| The server | Runs the workflow and creates a session thread for each agent as the workflow needs it |

Two rows are easy to confuse. The session's agent authors the program, but during the run it is the program that collects results. Those results don't go to the session's agent.

Your own influence travels through the agent. To affect how a run divides its work, or how it reacts when one of its agents fails, tell the agent. To halt a run, ask the agent to stop it.

Defining the run's agents can fall to either side. The program defines inline agents itself. Predefined agents come from you, through the `predefined_agents` list of `workflows`. Java and PHP call the list `predefinedAgents`, and C# and Go call it `PredefinedAgents` under `Workflows`. Whichever kind it is, each agent works in its own thread on a prompt from the program.